**Would the plugin be skipped? Check where the unknown code sits**

To decide whether an unfamiliar finding means a plugin would be skipped, look at which part of the report holds it. On a warning, validation saw no reason to skip the plugin. On an entry in `plugin_errors`, the plugin would be skipped. In `manifest_error_code`, the marketplace content could not be validated in the first place. This fallback exists because more report codes might be added to marketplace validation, the pre-connection check that the Plugins API offers to Claude Enterprise organizations.